**Does a frontier planner with cheap readers win on every research question?**

*I've been assuming that a two-model team in Claude Managed Agents beats a single strong agent for any web research.*

The advantage depends on the kind of question. The orchestrator pattern shines on coverage questions, where many facts must each be verified against a specific authoritative source. The Claude Cookbook example checks twenty facts, two for each of ten national parks, against nps.gov pages, with `claude-fable-5-1` planning and `claude-sonnet-5-5` reading by default. Because the reading is mandatory, what remains open is the rate it bills at and whether it happens in parallel.

Discovery questions hide one answer in a big search space, in the style of benchmarks like BrowseComp. They reward a frontier model's search intuition more, so the gap narrows. Managed Agents is in beta (`managed-agents-2026-04-01`).